**Q: So the entity list I give during setup is what the corporate-legal plugin uses to tell me which subsidiary filings are coming due, correct?**

Correct. In the corporate-legal plugin from Anthropic's claude-for-legal repository, the cold-start interview (the plugin's setup step) collects your entity list, and that list feeds this command:

```
/corporate-legal:entity-compliance
```

The skill initializes a compliance calendar from the list and surfaces annual-report and registered-agent deadlines. It works as an entity compliance tracker, letting you see which filings are due in the next 30, 60 or 90 days across your subsidiaries.